**Q: I'm a solo practitioner with no general counsel above me. I assume privacy-legal drops the approval-chain questions for me but keeps them for bigger firms?**

That's how it works. For a solo or small-firm practice, the `cold-start-interview` skill of the privacy-legal plugin (in Anthropic's claude-for-legal repository) tells Claude to skip the internal escalation chain. In the escalation table, the "escalate to" column becomes outside counsel or "no further escalation." For negotiating a DPA (data processing agreement), "escalate to GC" is replaced with "consult outside counsel" where applicable. A user at a midsize or large firm is treated differently: the interview asks about the approval chain, billing thresholds, and who signs off above the user.